When an outside law firm answers a status request with news of fresh events, recording them is a job for `/matter-update [slug]`, where the slug identifies the matter. The skill that drafted the request will not do it, because it treats the matter's `history.md` as read-only context and leaves it unchanged. That skill is `/oc-status`, in the litigation-legal plugin of Anthropic's claude-for-legal GitHub repository.